Resume setup is the control in the tenant view of the Claude for Government web portal that opens the setup wizard. A tenant administrator uses the wizard to complete two prerequisites that must be in place before members can sign in: verifying the agency's email domain, and connecting the tenant to the agency's identity provider through single sign-on.